**Q: Our backend is a mix of Java, PHP and Ruby services. I figured those languages were left out of SDK helper support for Claude's structured outputs. True?**

No. Java, PHP and Ruby each have SDK helper options for structured outputs, the feature that makes Claude's response follow a JSON schema you send. You can also supply a raw schema from a file, an OpenAPI spec or runtime code. In PHP, that means passing an associative array to `JSONOutputFormat::with()` inside `OutputConfig::with()`, as the `outputConfig` argument of `$client->messages->create()`:

```php
outputConfig: OutputConfig::with(format: JSONOutputFormat::with(schema: [
    'type' => 'object',
    'properties' => ['sku' => ['type' => 'string']],
    'required' => ['sku'],
    'additionalProperties' => false,
])),
```

Decode the text block of the response with `json_decode()`. With a raw schema, set `additionalProperties` to `false` on every object and remove unsupported features, which return a 400 error.